HIPAA status for async tools on the Claude Messages API is "not eligible." Async tools are the feature in which an application answers a slow tool call with `status: "running"` and delivers the result afterward. Their zero data retention (ZDR) status is different: they are eligible, with restrictions for Covered Models, though not on a message thread, since threads aren't ZDR eligible. The two statuses are separate, so ZDR eligibility doesn't make async tools HIPAA eligible.